**Why a slow MCP server can look healthy under `--load-rate`**

A server that cannot keep up with a target rate may still report good latency in an MCP Inspector load test. The cause is the default closed-loop behavior: when a scheduled start comes due and all workers are busy, that slot is discarded, and the server is sent less traffic than requested. Treating the rate grid as a fixed arrival schedule avoids this, and `--load-open-loop` turns that on. It works only alongside `--load-rate` or `--load-step-by rate`, where it applies to all stages.